**Q: I've built a few multi-step skills myself, and I assumed the clinical-trial-protocol-skill has Claude read all its step files up front so it knows the whole plan. Doesn't it?**

No, it says the opposite. The clinical-trial-protocol-skill in Anthropic's anthropics/healthcare repository instructs Claude: "Do NOT pre-read subskill files". A subskill is the file holding the instructions for one step, and each is to be loaded on demand, only when its step executes. The skill's stated reason is that pre-reading all subskills wastes context and memory.

Picking up earlier work is covered separately. The workflow automatically handles resuming from existing waypoints, the saved files that hold the analysis data from previous steps.